A support lead at a small software company, Adaeze, is reviewing a colleague's integration with the Claude API. She sees a short value attached to the links made for customers and wants to know what it says the customer will do after opening one.

The value is `"enroll_end_user"`. It belongs to the `UserProfileEnrollEndUserAction` object in the Claude API's Action URLs for user profiles, which are links that send a profile's end customer to the Verification Portal. The object has this field:

```
type: "enroll_end_user"
```

It means that the end-user whom the profile represents enrolls in a program. The action taken by whoever opens the URL is described by `UserProfileAction`, which is discriminated by `type`. Adaeze can therefore read `"enroll_end_user"` as marking the enrollment action for the person behind that user profile.